**Q: I generated a client from Zoom's OpenAPI spec and there's nothing for Zoom Phone or Whiteboard. Did my generator break?**

No, those APIs were never in the spec. According to the OpenAPI reference in the partner-built Zoom plugin (anthropics/knowledge-work-plugins), Zoom's official OpenAPI specs leave out the Phone API, Team Chat API, Mail API, Calendar API, Rooms API, Clips API, Whiteboard API, Contact Center API and AI Companion API. The reference adds that 20+ other modern Zoom APIs are missing as well. A code generator can only produce methods for what the spec describes, so the absence of Phone and Whiteboard from your client is expected given those deprecated specs.